A data analyst named Devon drafts a three-line request in Claude Code, decides the approach is wrong, and leans on Backspace until the text is gone.

The Claude Code prompt has line deletion shortcuts for this. `Ctrl+U` removes everything from the cursor back to the start of the line, and in multiline input Devon can press it repeatedly to clear across lines. `Ctrl+K` works in the other direction and deletes from the cursor to the end of the line, which suits cutting off a trailing clause. Both keys store what they delete, so the text can be pasted back afterward with `Ctrl+Y`.

Devon works on a Mac, where terminal emulators including iTerm2 and Terminal.app map `Cmd+Backspace` to `Ctrl+U`. Pressing `Cmd+Backspace` in those terminals therefore deletes to the line start as well.